`example-mcp` shows what a safe server name looks like for the MCP connector, the Claude Messages API beta that lets Claude call tools on a remote MCP server. It is short and uses only permitted characters: ASCII letters, digits, hyphens and underscores. Other names can return a 400 on Claude Opus 5.6 and Claude Sonnet 5.6. The name appears in both the connection definition and the toolset that references it:

```json
{
  "mcp_servers": [{"type": "url", "url": "https://example/sse", "name": "example-mcp"}],
  "tools": [{"type": "mcp_toolset", "mcp_server_name": "example-mcp"}]
}
```